**Fresh Helm install of a Claude Enterprise MCP tunnel, chart egress policy turned on, all traffic to Anthropic via a forward proxy. What goes under `anthropic`?**

Despite its name, that key takes the forward proxy's details on a new install: `port` is the proxy's port, and `cidrs` lists its IP ranges.

```yaml
networkPolicy:
  egress:
    enabled: true
    anthropic: {port: 3128, cidrs: [10.20.0.15/32]}
    mcpServers:
      - {cidr: 10.0.12.7/32, port: 9000}
```

List all of your own MCP servers under `mcpServers`, including any in the release's namespace. This pattern is for new installs only; a running stack leaves `anthropic` unchanged at first. Anyone not using the chart's egress policy should leave the `networkPolicy` block out of `values.yaml` entirely.